**Checking both client certificate locations in Claude Desktop on 3P**

For a gateway that requires a TLS client certificate (mutual TLS, or mTLS), a reply from Claude in both the Claude tab and the Code tab shows that the PEM files work. The copy in the operating system's certificate store is checked separately with **Test connection**. Claude Desktop on third-party (3P) doesn't present the certificate until the gateway's address has been applied. If the app was configured earlier, quit it and open it again. Otherwise, apply the address by clicking **Apply Changes** and then **Save & Restart**.